**Q: Can I just ask for datasets in plain words with Collibra in Claude?**

Yes. According to Collibra's listing in the Claude marketplace, its MCP server lets users discover and search both data assets and business glossary terms using natural language. The MCP server is the piece that connects an AI assistant to the organization's enterprise data intelligence platform. Two tools in its list carry "discover" in their names, one for each kind of content:

```
discover_data_assets
discover_business_glossary
```

The first refers to data assets and the second to the business glossary. Both are among the 24 tools on the Collibra plugin's page.